# Practice problems: should this MCP tunnel CA be revoked?

Each problem involves a Claude Enterprise MCP tunnel (release 3.0.0 or later if it's a research preview tunnel). The "list" means the fingerprints of certificate authorities (CAs) still in use, which an Owner (Owner or Primary Owner) compares with the non-revoked entries under **Certificates**.

**1.** A cluster that once connected to the tunnel now prints no fingerprint, and the team never recorded its old one.
*Answer:* Revoke nothing, and contact your Anthropic account team. With a record, the old fingerprint would go on the list. The same rule covers an install that prints a fingerprint the Owner doesn't find under **Certificates**.

**2.** A stopped install serves no requests. Does it need the tool call test that precedes revocation?
*Answer:* No, and neither does an install whose CA is revoked or expired. Its CA stays on the list regardless.

**3.** A CA replacement stopped at the limit of two CAs. Revocation requires that no replacement be under way. Is this a blocker?
*Answer:* No. A replacement that stopped at that limit isn't under way.

**4.** The tunnel has a single install, both entries are on the list, and the team needs room.
*Answer:* Revoke nothing, and contact your Anthropic account team. With several installs, the way to make room is to remove a cluster or host whose CA no other install shares, and the account team is the fallback when none fits.

**5.** The Owner revoked an entry that nobody recognizes.
*Answer:* Also respond to the tunnel as compromised. One entry for a CA that an install lost is accounted for, except when its key could be exposed.